`platform_memory_store_created`, `platform_memory_created`, `platform_memory_updated` and `platform_memory_deleted` are memory activity types in the Claude Compliance API Activity Feed. On these four, the `ip_address` field can hold `0.0.0.0`. That value says one thing only: no client address was recorded for the activity. It is not evidence about the performer, so it cannot be used to decide whether the user acted or Anthropic did.